Claude Fable 5.2 "works until the job is actually complete instead of stopping at a plausible checkpoint," said an unnamed customer who had it run a 10–12 hour security audit. Quoted on Anthropic's AI agents solutions page, the customer was impressed by the model's self-correction and its honesty about gaps. The customer said that at high effort they would use it over what they currently run for long unattended audits and doc-heavy work.